# How to handle `target` objects in a Python browser use executor

Members of the browser use tool (`browser_toolset_20260801`) that act on a location receive a `target`. Your executor, the code that drives the browser, branches on `target.type`.

**1. Recognize the two shapes.** A `CoordinateTarget` has type `"coordinate"` and integer `x` and `y` fields in viewport pixels. A `RefTarget` has type `"ref"` and a `ref` field such as `"ref_2"`.

**2. Know which members take which.** The five clicks (`left_click`, `right_click`, `middle_click`, `double_click`, `triple_click`) and `hover` accept both. Only coordinates work for `scroll`, `mouse_move`, `left_mouse_down`, `left_mouse_up` and `left_click_drag`, whose `from` and `target` are both coordinates. Only references work for `scroll_to`, `form_input` and `file_upload`; the last should stay disabled unless needed.

**3. Record references as you issue them.** When your `read_page` or `find` handler writes a line such as `button "Search" [ref_4]`, store the link from `ref_4` to the node, using an accessibility-node ID, a selector or something equivalent. References also come back as the `ref` parameter of `read_page`, requesting a subtree.

**4. Resolve, or report the miss.** In this sketch, `refs` is the current tab's map:

```python
def resolve(target, refs):
    if target["type"] == "coordinate":
        return (target["x"], target["y"])
    ref = target["ref"]
    if ref not in refs:
        raise ValueError(
            f"{ref} is stale or not found on the current page. "
            "Re-read the page to get fresh references."
        )
    return refs[ref]
```

The calling loop turns the exception into a `tool_result` with `is_error: true` and the text `Error: ` followed by the message. This check can't be left to the API, which is unable to detect unknown or stale references. Given that error, a supported model such as `claude-sonnet-5-6` reads the page again.